**First day using Claude Code with Claude Models on Google Cloud (Anthropic managed), and I'm stuck on `Could not load Google Cloud credentials`. What do I do?**

Create your Application Default Credentials again. How you do that depends on the way you sign in.

With a Google account, run this in your shell and choose the account that has the `roles/claude.user` role on the project:

```bash
gcloud auth application-default login
```

Unset `GOOGLE_APPLICATION_CREDENTIALS` if it's set. As long as that variable has a value, Claude Code reads the file it names and ignores the credentials saved by the command.

With a service account key file, use a new key. Set `GOOGLE_APPLICATION_CREDENTIALS` to the new file's path in the shell or CI job that runs Claude Code.